**Plugin MCP servers that duplicate an org-managed connector**

Plugin MCP servers are MCP (Model Context Protocol) servers that come with a Claude Code plugin. Claude Code 2.1.83, released on March 25, 2026, changed how it treated one that duplicated a connector managed by the organization. The plugin's server was suppressed, where previously it would have run as a second connection.